Two `null` values appear in the sample object returned for a freshly created scheduled deployment in Claude Managed Agents (beta): `paused_reason` at the top level and `last_run_at` inside `schedule`. Beside them, `status` reads `"active"` and `id` holds a value like `depl_01xyz`. The cron settings from the request are echoed back as well, for instance `"type": "cron"`, `"expression": "0 20 * * 5"` and `"timezone": "America/New_York"`. Together these fields belong to the deployment object that the Deployments API returns.